# Briefing: Sending-Domain Risk in Small Business Outreach

**Background.** The outreach-composer skill belongs to Anthropic's Small Business plugin, published in the GitHub repository anthropics/knowledge-work-plugins. Its gotchas reference file lists the ways a single bad draft can make a business owner abandon the skill. Each gotcha gives a reason it matters, a bad approach and a good one.

**The worst failure.** One entry is ranked above the others: sending to inferred addresses at volume. An inferred address is pattern-guessed, as opposed to verified. The file calls this "the most damaging failure here" and adds that the owner has no way to see it coming.

**How the harm unfolds.** Bounces at volume get the sending domain flagged. That degrades the owner's real customer email for months, and, in the file's words, "nobody connects it back to an outreach batch from July."

**The bad approach.** In the file's example, a batch has 12 contacts, 3 of them with pattern-guessed addresses, and the messages go to all 12.

**The good approach.** The skill tells Claude to do four things before such a batch is sent:

1. Say how many contacts are inferred, for instance 3 of 12.
2. Recommend confirming those contacts first.
3. Explain that bounces at volume hurt the sending domain for months, customer mail included.
4. Ask the owner to choose: "Approve all 12, or just the 9 verified?"

**Why the owner decides.** The skill's position is that owners cannot be expected to know this risk, so Claude has to describe it and offer the real choice.